**Q: This round I added a rule about when my Claude agent should search, expecting more tool calls. The tool-calls column is identical to last round. So the rule is free?**

Suspect your runner instead. In a `/claude-api hillclimb` loop (change the app, rerun a fixed eval, compare), a column that fails to move the way the round's change predicts points to a bug in the eval runner and is not a finding.

That check belongs to a routine for every round. The spot-checks you ran before the loop started get repeated on the new row of the status table, and also on the Summary tab if you use the full viewer, `build-report.mjs`. Each metric and performance column has to be present, plausible and consistent with the change. Do this before anyone relies on the round's report.